**Is it safe to apply a Claude Tag settings sync without reviewing the diff?**

*My script makes Slack channels match our repo. Removing undeclared settings seems harmless, so can I just run it?*

Review it first. A version-control sync through the Claude Tag API (beta, Claude Enterprise organizations only) can end running sessions or let Claude answer where it didn't before. Look for three changes:

- Changing a guest policy, which sets what Claude does while a Slack guest is present, can end running sessions.
- Clearing a stored `false` can turn Claude on.
- Clearing a guest policy of `restrict` can let Claude answer while a Slack guest is in the channel.

Two of the three come from clearing, which makes a channel inherit the setting again, so removals need as much attention as edits.